The OAuth app for Sign in with Claude (beta) is the registration that represents a developer's product on Claude Platform. The developer registers one such app and gets its client ID. That single app serves both places where a sign-in can start: the developer's connector in Claude and the developer's product, meaning the app or website.